**Q: I run Claude Code from scripts with `claude -p`, and I suspect that some runs finish on a different model than they started with. Can I detect that programmatically?**

Yes, through the JSON output. Claude Code 2.1.359 (January 5, 2027) added `model_fallbacks` to the output of:

```bash
claude -p --output-format json
```

When the main conversation switches models after an error or after a flagged message, `model_fallbacks` gives both models and the reason for the switch. Your script can read it to log which model the conversation left, which one took over, and why. Note the scope: the field reports on the main conversation, and on switches caused by an error or a flagged message.